A new hire at a photo-marketplace startup is asked to report token usage for "the captioning key in the production workspace." She knows both by their nicknames, but every example she finds for the Usage and Cost Analytics API (beta) filters on strings such as `apikey_01Rj2N8SVvo6BePZj99NhmiT` and `wrkspc_01JwQvzr7rXLA5AGx3HKfFUJ`.

Those strings are IDs, and there are two ways to find them. The List API Keys endpoint gives API key IDs and the List Workspaces endpoint gives workspace IDs, which suits a reporting script. For a one-off lookup, the Claude Console shows them too.

Once she has the values, they go into the `api_key_ids` and `workspace_ids` arguments of `client.beta.organization.analytics.usage.list()` in the Python SDK. In a raw query string, filters use bracket notation, such as `api_key_ids[]=apikey_...`, repeated once per value, with up to 100 values per filter.